Eligibility list requests, which fetch Anthropic's list for checking whether a company's customers ("end customers") qualify for zero data retention (ZDR), work only on the Claude API. A company that serves Claude through a cloud platform sends these requests from its organization on the Claude API. One download per list version is enough, and it should not be repeated for each end customer. When the API isn't an option, the company's Anthropic account team can send the list as a file, and the company should also ask for that version's ID.